**How do I start the preview server from a subdirectory?**

My `package.json` is in `web/`, not at the top of the repo. Do I need to write out the full path on my machine in Claude Desktop's `.claude/launch.json`?

**Answer:** A full path isn't needed. Set `cwd` in the configuration entry. It is the working directory, given relative to your project root:

```json
{
  "name": "web",
  "runtimeExecutable": "npm",
  "runtimeArgs": ["run", "dev"],
  "cwd": "web",
  "port": 3000
}
```

Leave `cwd` out and it defaults to the project root, so servers that start from the top of the repo need no value at all. When you want to reference the project root explicitly, use `${workspaceFolder}`.